**Subagent output only shows up once it's finished. Which URL and parameter give me partial text?**

*Using Claude Managed Agents, reading a session thread's event stream.*

Add the `event_deltas[]` query parameter to the thread stream:

```
GET /v1/sessions/{session_id}/threads/{thread_id}/stream
```

Event deltas preview text while the model is still generating it. The session-level stream had them first, and on July 22, 2026, session thread event streams began accepting the same `event_deltas[]` parameter, which lets you watch a subagent's text as it is produced. One limit applies: a connection previews only the thread that it is reading. If the text you want belongs to another subagent, connect to that subagent's `thread_id` with the parameter set.